**What kind of organization is Pacific Community Ventures? I saw its name on a Claude case study.**

Pacific Community Ventures (PCV) is a small nonprofit lender based in North America. The Claude customer case study about it describes it as a mission-driven community lender that backs small business owners who can't get capital or quality mentorship from traditional banks. Its goal is to create good jobs in the communities it serves. That work runs along two tracks: research that centers the workers and owners behind the numbers, and moving capital to entrepreneurs whom conventional finance overlooks. Anthropic lists the story under the industry label Beneficial Deployments, and CEO Bulbul Gupta calls PCV "a nonprofit responsible small business lender."